**Bad credentials across Claude platforms**

An expired key, a revoked key and a malformed key all lead the Claude API to the same response: status 401 with type `authentication_error`. Developers using Claude Platform on AWS have two more suspects for that error, namely their AWS credentials and the request's SigV4 signature. For those calling Claude Models on Google Cloud (Anthropic managed), faulty Google Cloud credentials can be what lies behind the 401.